**Q: A diagnosis gets a bad grade in the On-Call Kit's replay eval. Then what?**

You write a proposed change to a playbook. Anthropic's On-Call Kit grades its playbooks through a replay evaluation described in `eval/replay.md`, and one rule applies every time it is run: "a bad grade indicts a playbook file, and the finding is a proposed diff to that file — not just a note." The blame therefore lands on a specific file, and the output is a concrete edit to it. Recording that the routing was wrong would not satisfy the rule, whereas a diff amending the responsible playbook would. The rule holds at the setup gate, during the shadow period, after substantial playbook changes and after major infrastructure changes.